How do you test a ticket sorter properly? A developer at a 3D printer manufacturer has been eyeballing a handful of Claude's labels for tickets about clogged nozzles and warranty claims. He wants fuller sample code and a more careful way to judge the results.

Anthropic's classification recipe in the Claude cookbook covers both needs. It offers more example code and detailed evaluation guidance for classification work such as routing support tickets with Claude. The address is:

https://platform.claude.com/cookbook/capabilities-classification-guide

The recipe also details an approach that suits highly variable tickets, where enough examples are hard to fit in one prompt. A vector database runs a similarity search over a dataset of examples and retrieves the most relevant ones for each query. That approach has been shown to improve accuracy from 71 percent to 93 percent.